A tour operator hires Camille every summer and removes her from its Claude Team plan each autumn. This spring the administrator, Ben, is about to invite her under a new email address and expects she will start with an empty account as a matter of course.

Ben should use her old address instead. When a member is removed from a Claude Team or Enterprise organization and later added back to the same organization using the same email address, their previous chats, projects and skills are restored. The conditions are the same organization and the same address. Removal alone never deleted Camille's account or data. Permanent deletion, which an Owner or Primary Owner can request from Anthropic Support, is a separate step that can't be undone.